**Questions and answers on using the AdvisorWorld Reference Data plugin**

*What tools does the plugin provide?*

AdvisorWorld Reference Data, a Claude marketplace plugin for U.S. state tax reference data, has seven tools:

- `compare_estate_tax`
- `compare_states`
- `compute_state_tax`
- `dataset_info`
- `estate_dataset_info`
- `get_estate_tax_profile`
- `get_state_tax_profile`

*Is an account or API key needed?*

No. All seven tools work without an account and without an API key.

*Can the tools change data?*

They cannot. Every one of the seven is read-only.

*Will the plugin estimate state income tax?*

It can, under a condition. An estimate of U.S. state income tax is offered only when the required inputs are substantiated.

*What else can it do besides estimating?*

It can compare jurisdictions against one another, and it can inspect the versions and coverage of its datasets.

*Does the output count as tax advice?*

It does not. The tools supply reference information, and that information is neither tax advice nor legal advice. This applies to all seven tools, from `compute_state_tax` to `get_estate_tax_profile`.